**Q: I'm getting a 400 when adding another domain rule to a Claude Tag Bundle. How do I tell what the cause is?**

Read `error.details.error_code` in the response body. The Claude API's beta Create Bundle Domain endpoint, `POST /v1/organizations/claude_tag/bundles/{bundle_id}/domains`, puts its specific error code there.

If the code is `domain_limit_exceeded`, the Bundle already holds as many Bundle Domains (its allow and block network rules) as it can. Only a create returns that code. The endpoint's other codes with HTTP status 400 are `bundle_attachment_not_supported`, `bundle_on_call`, `cmek_not_ruled_out`, `cmek_operation_unsupported` and `credential_host_restricted`. Branch on the code rather than on the status, since all six share the same one.